Read-only tools from Microsoft 365, Slack, Linear, and some other known connectors stopped asking for approval in chats and tasks when Claude Desktop v20.3155.1 reached third-party (3P) deployments on 2026-12-24. Two settings bring the prompts back. The broad one covers all the tools at the price of ending saved approvals:

```
mcpPersistentAlwaysAllowEnabled: false
```

The narrow one works tool by tool, by giving a tool the value `ask` in `toolPolicy`.